**Q: Our status badge for the main agent flips to idle while it's clearly still busy. It started after the agent began launching workflow runs. Bug?**

The badge is probably reacting to other threads' events. In Claude Managed Agents (beta), threads belonging to a dynamic workflow run cross-post their lifecycle events to the primary thread: `session.thread_created` and the `session.thread_status_*` family. A handler that updates on every thread status event will therefore pick up statuses that aren't the primary thread's.

Read `session_thread_id` on each status event and update the badge only when the event belongs to the primary thread. Message events from run threads aren't cross-posted, so stream the individual thread to see those. If you use webhooks, expect thread webhooks for run threads too, as for any child thread.